Devon stopped a long migration conversation on Friday and wants it to carry on unattended on Monday while he does other work. In the past he ended up with a second, duplicate session without being told, and lost track of which one held the latest progress.

Claude Code changed this behavior in version 2.1.257 (September 1, 2026). The command that resumes a session in the background is:

```bash
claude --resume <session-id> --bg
```

From that release, when nothing is running the session, the command continues it under its own ID instead of silently starting a copy. The condition matters: keeping the same ID applies when nothing else is running that session. When a copy is made, Claude Code announces it. Since Devon's Friday session is not running, his Monday work continues under the original ID.